**Q: I'm reading through Anthropic's Long-Horizon Coding Agent Demo, the re:Invent 2025 one. When one of its AWS or GitHub calls blows up, does the whole container go down?**

That depends on which call fails. According to the onboarding guide in the archived riv2025-long-horizon-coding-agent-demo repository, most AWS and GitHub operations are wrapped in try/except with fallback behavior. The guide gives two contrasting cases. A failure in CloudWatch metrics is tolerated, and the container continues running. A failure to fetch the GitHub token is fatal, and the container exits with an error. Bear in mind that the repository was built for the AWS re:Invent 2025 demo and is no longer maintained, so it will get no further bug fixes.